A finance manager has room in next quarter's plan to automate one process and cannot decide between invoice matching, expense review and vendor onboarding. Her company already uses Scribe, and she wants Claude's help in choosing.

With Scribe MCP connected, Claude can do three things that bear on her question. It can search Scribe guides and documents, explore mapped workflows, and review ranked automation opportunities. The Scribe MCP listing in the Claude marketplace gives two purposes for these abilities: helping a user decide what to automate next, and giving agents grounded context. The first fits her case, so she can ask Claude to review the ranked automation opportunities and explore the mapped workflows for her team. The second purpose would apply to an engineer who builds an agent and wants it to have grounded context.